**Anthropic TypeScript SDK 1.20.0**

Version 1.20.0 of the Anthropic TypeScript SDK, dated 2026-12-10, brought four API additions. Two of them concerned the usage and cost reports, which gained filtering and grouping by claude.ai Project and, separately, filtering and grouping by Project tag. The Admin API received support for Project tags. The fourth addition was `delivery_health.traces`, which the release put on beta telemetry destinations.